PDF Tools is a plugin listed in the Claude marketplace that, by its listing's description, turns Claude Desktop into a complete PDF workstation with local file operations. With it, a user opens any PDF already stored on their computer and works on it directly. The supported work includes reading and searching in an interactive viewer, filling and signing forms, extracting text and data, and merging, splitting and comparing documents.